`resultsStreaming(batch.id())` retrieves the results of a Claude Message Batches API batch in the Anthropic Java SDK. It returns a `StreamResponse<MessageBatchIndividualResponse>`, opened in a try-with-resources block. Each element is the response for one request and carries that request's `customId()`.

```java
import com.anthropic.core.http.StreamResponse;
import com.anthropic.models.messages.batches.MessageBatchIndividualResponse;

try (StreamResponse<MessageBatchIndividualResponse> results =
        client.messages().batches().resultsStreaming(batch.id())) {
    results.stream().forEach(response -> {
        String id = response.customId();
        System.out.println(id);
    });
}
```